**Fields returned when you read a Claude API review notice**

*Q: Before I write the parsing code, which fields should I expect back when I fetch a single compliance review notice?*

A 200 response from Get Review Notice (`GET /v1/compliance/review/notices/{notice_id}`, beta Compliance review, Claude API) contains a `BetaComplianceReviewNotice` object, a message from Anthropic to an organization. The example response has eight fields: `id`, `case_ids`, `created_at`, `kind`, `message`, `organization_id`, `respond_by` and `type`.

```json
{
  "id": "id",
  "case_ids": [
    "string"
  ],
  "created_at": "2019-12-27T18:11:19.117Z",
  "kind": {
    "type": "response_requested"
  },
  "message": "message",
  "organization_id": "organization_id",
  "respond_by": "2019-12-27T18:11:19.117Z",
  "type": "compliance_review_notice"
}
```

Values such as `"id"` and `"message"` here are placeholders. An Admin API key with the `read:compliance_review_cases` scope can make the call.